**Two tool calls came back in this Claude API response. Do I owe two results?**

```json
{
  "stop_reason": "tool_use",
  "content": [
    { "type": "text", "text": "I'll fetch the article and check your system at the same time." },
    {
      "type": "server_tool_use",
      "id": "srvtoolu_01HxbWnMRmbWyMfUtJKC45rA",
      "name": "web_fetch",
      "input": { "url": "https://example.com/article" }
    },
    {
      "type": "tool_use",
      "id": "toolu_01PjgRJLbXrXEMZwDNYLnBqk",
      "name": "run_command",
      "input": { "command": "uname -a" }
    }
  ]
}
```

You owe one. Count the `tool_use` blocks, which are the client calls your code runs, and send a `tool_result` for each. The `srvtoolu_` call is a server tool that the API runs later, so it gets nothing from you:

```json
{
  "role": "user",
  "content": [
    {
      "type": "tool_result",
      "tool_use_id": "toolu_01PjgRJLbXrXEMZwDNYLnBqk",
      "content": "Linux demo-host 6.8.0-52-generic x86_64 GNU/Linux"
    }
  ]
}
```

Put only `tool_result` blocks in this message. Text added after them ends the assistant turn with `web_fetch` unresolved, and the request fails with a 400.